**Once the Onfire connector is added to Claude, what can I actually do with it?**

Onfire's Claude marketplace listing describes four kinds of work. You can run AI prospecting, which ranks buyers and champions. You can enrich contacts, adding emails and phone numbers that Onfire describes as verified. You can build account research briefs and source accounts within your territory. You can also analyze community sentiment and intent. The connector does this by bringing Onfire's revenue intelligence for technical-buyer go-to-market work into Claude, and its tool list includes `ai_prospecting`, `contact_data_enrichment`, `account_research` and `community_messages_sentiment`.